The sox-testing skill in Anthropic's Finance & Accounting plugin recommends SOX sample sizes according to how often a control operates. For an annual control the population is 1, and that instance is tested. A quarterly control (population 4) gets a sample of 2. Monthly controls (12) get 2–4, weekly controls (52) get 5–15, and daily controls (about 250) get 20–40, with the point in each range based on risk. Per-transaction controls have a population that varies and get 25–60, based on risk and volume.